**API says `"enabled": false`, yet Claude is on in our shared Grid channel. How?**

Check the other workspaces that share the channel. In a Slack channel shared across Enterprise Grid workspaces, Claude can be on because it is turned on for the same channel under another workspace. The `enabled` setting that the Claude Tag API returned under the workspace you queried doesn't settle the question.

For an audit, a single `false` result is not proof that Claude is off in a shared channel. Look at how that channel is configured under each workspace that shares it before you mark it as off. The Claude Tag API is a beta and is offered only to Claude Enterprise organizations.